**Self-approved actions in Claude Science, plus Academy and watch access**

The standalone Claude Science desktop app has a mode, called auto mode, where Claude approves its actions itself. Whether an organization's members may use it is shown by the boolean `claude_science_auto_mode_enabled` in the Compliance API's Get effective organization settings response. The same response tells if Claude is available to members within Claude Academy (admin label "Claude in Academy") through `claude_academy_inference_enabled`. Member access to Claude for Apple Watch appears there as `claude_for_apple_watch_enabled`.